**Confirming a CLI prints its Claude Code hint only when it should**

Two terminal runs show whether a CLI's plugin recommendation for Claude Code is gated correctly on the `CLAUDECODE` environment variable, which Claude Code sets to `1` in its commands:

```shell
CLAUDECODE=1 example-cli
example-cli
```

The second run, with no variable, should add nothing to the normal output. The first run should put one additional line on stderr, and that line is the `<claude-code-hint />` tag. Substitute the real command name for `example-cli`.